Amazon Bedrock's entry for preserved thinking has four models and one API. Through the Messages API, the feature is available for Claude Fable 5.1, Claude Opus 5.5, Claude Sonnet 5.5, and Claude Haiku 5.5. Preserved thinking determines whether the model can use a thinking block, its earlier reasoning, that your code sends back. Do not confuse this platform with Amazon Bedrock (bedrock-runtime), which is listed separately and has nine models with the feature.